At the end of the month, a landscaping contractor has a spreadsheet export from his bookkeeping software and a bank statement. He has connected nothing to Claude and assumes he can get only a partial result.

The month-end-prep skill in Anthropic's Small Business plugin covers his case. Its CSV and statement-upload path still produces a full month-end close, alongside the connector sources the skill added: ledgers such as QuickBooks and Xero, Shopify, Ramp, Expensify and payroll. He supplies the CSV export, uploads the statement and describes what he needs.

Uploads also fill gaps for some connected ledgers. MYOB supplies no bank balances, so its bank side comes from a statement upload. With Zoho Books, the P&L and the bank statement come as exports.

The plugin does not provide financial, tax, legal or HR advice. He should review the close, with a qualified professional where appropriate.